A `DIRECT` answer from your PAC (proxy auto-configuration) script for the inference endpoint leaves the agent in Claude Desktop on 3P, the Claude Code engine, with no proxy at all, even for hosts the script would proxy. This is common when the gateway is on the internal network. If the agent's other traffic must be proxied, set `HTTPS_PROXY` and a `NO_PROXY` entry for the gateway's domain through Claude Code managed settings (Claude Desktop 1.44121.1 or later). Here `.example.corp` stands for that domain:

```json
{
  "env": {
    "HTTPS_PROXY": "http://proxy.example.com:8080",
    "NO_PROXY": "localhost,127.0.0.1,::1,.example.corp"
  },
  "parentSettingsBehavior": "merge"
}
```

Add `parentSettingsBehavior` in a device's first managed settings, and don't change it in existing ones.